**Telling input, output and cache cost apart**

Token cost in the legacy Claude Enterprise per-user cost report can be labeled five ways: `uncached_input_tokens`, `output_tokens`, `cache_read_input_tokens`, `cache_creation.ephemeral_5m_input_tokens` and `cache_creation.ephemeral_1h_input_tokens`. These labels apply only to rows whose cost component, `cost_type`, equals `tokens`. A row for `code_execution` or `web_search`, or one holding the combined total, carries null instead. The field that holds the label in `GET /v1/organizations/analytics/user_cost_report` rows is `token_type`.